Order of work can save a step on Amazon Bedrock. A team that connects an Amazon S3 bucket first might later learn that the model didn't need one, because zero data retention confirmed by AWS removes the bucket requirement for Claude Opus 5.6. Hence the sequence: check how data retention works for Claude Opus 5.6 on Bedrock, then begin setting up Enterprise Frontier Safeguards (EFS), which is in beta. For any other model, ask AWS before going without a bucket.